**Q: I'm modelling the MCP schema types in my own codebase and want the hierarchy right. Are `inputResponses` and `requestState` defined specifically for tool calls?**

They come from a parent type. In Model Context Protocol (MCP) version 2026-07-28, `CallToolRequestParams`, the parameter object of a `tools/call` request, inherits three fields from `InputResponseRequestParams`: `_meta`, `inputResponses` and `requestState`. The only fields that `CallToolRequestParams` adds itself are `name`, the name of the tool, and `arguments`, the arguments to use for the call.

To mirror the schema, put the required `_meta` (a `RequestMetaObject`), the optional `inputResponses` (an `InputResponses`) and the optional string `requestState` on the base type. Then declare the required string `name` and the optional `arguments` object on the tool-call type.